**Which Claude products fall under the unified HIPAA setting?**

*Question:* Short version, please. What's in and what's out?

On Claude Enterprise, the unified HIPAA configuration includes seven things:

- chat
- Claude Code (local mode)
- Cowork (local mode)
- unified Claude
- Claude Code cloud sessions
- scheduled tasks that run in the cloud
- Remote Control

"(local mode)" refers to a local session rather than one running in the cloud. The exclusion to watch is Cowork in the cloud outside unified Claude, which the configuration doesn't include. Being included doesn't mean a product works unchanged, either: the unified HIPAA configuration also restricts features in these products. The setting is for organizations that handle protected health information and have a Business Associate Agreement with Anthropic.